**Q: I saw a `debug-model` command in Anthropic's Claude for Financial Services repo. What is it for, and what do I pass to it?**

The `debug-model` slash command debugs and audits a financial model for errors. It belongs to the financial-analysis vertical plugin in the anthropics/financial-services GitHub repository, where vertical plugins are bundles of skills, slash commands and data connectors grouped by financial-services vertical. The command takes one argument, the path to an Excel model file in .xlsx format. Its front matter, the metadata block at the top of the command file, states both points:

```yaml
---
description: Debug and audit a financial model for errors
argument-hint: "[path to .xlsx model file]"
---
```

The command is defined in `plugins/vertical-plugins/financial-analysis/commands/debug-model.md`.